On his second day in marketing, Jamal is asked for an event landing page. He starts hunting through shared folders for logo files, font names and hex codes so that he can paste them into his request.

His company has already set up its design system in Claude Design, so the hunt is unnecessary. A new Claude Design project automatically inherits the organization's design system. Brand colors, fonts and components are in place, with no brand assets to upload and nothing to configure. This holds once the organization's design system has been set up.

If Jamal later thinks a different design system should be the company standard, his role matters. On Team and Enterprise plans, only an Owner or Primary Owner can share a design system with everyone in the organization or set the default, so anyone in another role has to ask one of them.